When a reply from Claude Fable 5, Fable 5.1, or Fable 5.2 begins to appear and the safeguards then cut it off, the user still pays for part of the exchange. Two things count toward the cost: the tokens in the input and whatever output had streamed up to the moment of the block. The price follows the rates of whichever model generated those tokens. This billing rule is the one for requests blocked midstream.